A payments developer returns from a long meeting to find that the bot has flagged her incident as abandoned. She is still working on it and worries that it has been shut.

It hasn't. In the lifecycle sweep of Anthropic's oncall-kit, a scheduled check of open incidents, `stale` is the one state the Claude on-call agent reports on its own. `ONBOARD.md` calls it a nudge, never a closure. The flag means Claude found three independent signs of abandonment: the thread was quiet past the policy window, nothing in the alert feed named the incident, and the symptom was absent from the latest *finished* run.

Claude is asking her to close the incident or post an update. Each stale flag includes a one-line summary of its evidence, which makes disputing it cheap. When she posts an update, the incident returns to `active`.